The developer of a wine-pairing chatbot meets three phrases while reading about Claude: model ID, alias and pinned snapshot. She has been treating all three as a single idea and wants to sort them out before settling on the string that goes into her requests.

Claude Platform answers this in one place. The page titled "Model IDs and versioning" describes how model IDs work, how aliases work and how pinned snapshots work, so there is no need to piece the explanation together from several pages. Its address is:

```
https://platform.claude.com/docs/en/about-claude/models/model-ids-and-versions
```

Her chatbot runs on Claude Opus 4.8, a legacy model whose ID on the Claude API is `claude-opus-4-8`. That string tells her what to send. "Model IDs and versioning" supplies the background on how such identifiers behave.